**Briefing: "How Miro's champions run their week with Claude Cowork"**

Anthropic published this customer Q&A with three employees of Miro, the company building a collaborative workspace where agents and teams converge. Its subject is Claude Cowork, which gives Claude access to a user's local files and lets it complete tasks autonomously, bringing agentic capabilities to non-technical knowledge work.

The three people interviewed, whom the Q&A calls champions, were:

- Kate Hostetler, Senior Product Marketing Manager
- Nicole Judson, Influencer Marketing Manager
- Betty Woods, Scaled Success Lead for Global Programs

What Miro's champions built with Cowork included an influencer content reviewer, an automated project tracker, and a thought partner that pressure-tests half-formed problems before there is anything to draft.

Each interviewee reported a result from her own work.

- **Hostetler** said that her automations, which triage Slack and email, prepare her for meetings and keep projects documented, easily save her several hours a day.
- **Judson** measured the share of influencer content that went live within 48 hours. At Miro's Canvas 2025 event the figure was 64%. Across the three Canvas 2026 events, after Cowork was implemented, the average was 99%. She described Cowork as central to making review fast enough to hit that window.
- **Woods** used to update a project-tracking Miro table line by line on Friday mornings, which took over 90 minutes. She said Cowork now handles the documentation in about 10 minutes, and she spends the saved time drafting briefs for a project's next phase, identifying key wins and proactively solving blockers.